Files that Claude gives a member in a conversation, such as documents or spreadsheets, have a date-based deletion rule in the new unified Claude experience on Enterprise plans. Almost all files given on or after October 8, 2026 are deleted with the conversation, including under the retention period, unless another conversation or project in the organization uses them. Older files may remain after their conversation is deleted.